# What users see under each Amazon Bedrock authentication approach

The credential that an administrator configures for Claude Desktop on 3P with Amazon Bedrock determines what a user meets on first launch and how often the user signs in again.

**Bearer token** (`inferenceBedrockBearerToken`). This is a long-lived shared key in the managed profile. The app opens on a welcome screen, and the user clicks its button to continue. Re-authentication never happens until the administrator rotates the key in the managed profile.

**In-app AWS sign-in** (the `inferenceBedrockSso*` keys). A **Sign in with AWS** page appears, the user approves in the browser, and the app closes the page. The next prompt comes when the IAM Identity Center access portal session expires, after 8 hours by default and configurable up to 90 days. The prompt appears inside the app, and no terminal is needed.

**Named profile** (`inferenceBedrockProfile`). The first launch has two possible paths. With a fresh AWS SSO cache, the user sees the same welcome screen as with a bearer token. Otherwise the app prompts in-app and runs `aws sso login` on the user's behalf, which opens the browser. Each time the IAM Identity Center session expires, the app prompts and runs that command again.

**Identity provider sign-in** (`inferenceIdpOidc`). This approach is for organizations with an authenticating proxy in front of Amazon Bedrock. The app shows a sign-in page, and the user signs in at the organization's identity provider. An expired token is renewed silently, and the user is prompted again if that renewal fails.